For a report on AI in software tooling, an industry analyst needs volume figures. She wants to know whether automated bug diagnosis and code review run at large scale anywhere, or only in demonstrations.

Anthropic's case study on Sentry, the software monitoring platform, reports two numbers. With Claude, Sentry achieved the ability to efficiently process over 1 million RCAs a year. RCA stands for root cause analysis, the diagnosis that Sentry's AI debugging agent, Seer, builds by querying source code and telemetry. The case study also lists near immediate reviews provided on over 600k pull requests a month.

The periods differ, so she records them separately: the root cause analyses are counted per year and the pull request reviews per month. She attributes both figures to Anthropic's case study.